**A colleague mentioned that Anthropic measured 39% savings from "pruning". Is that an API option I can switch on?**

It isn't a Claude API setting. The prune was a short function inside the code of Anthropic's issue-triage agent. At each task boundary, it replaced every search result of over 2,000 characters with a one-line extract. The 39% saving came from the long run; on the 20-issue run it saved little or nothing. Both results are from an earlier model without preserved thinking.

Don't copy the technique onto models with preserved thinking, which include Claude Haiku 5.5, Claude Sonnet 5.5, Claude Opus 5.5 and Claude Fable 5.2. Editing a tool result there invalidates the thinking blocks after it, and the request can get a 400 error. Use server-side compaction on those models.